An online course provider wants to generate quiz questions for a large lesson backlog in one bulk job, from a workspace where its own staff review traffic and data goes to its own bucket.

Bulk jobs use the Batch API, which Enterprise Frontier Safeguards (EFS, in beta) supports only partly. Some organizations can't use it in an EFS workspace at all. For those that can, two limits apply:

- Batches aren't eligible for Zero Data Retention (ZDR). Anthropic stores a batch's prompts and responses outside the customer's bucket for up to 29 days.
- The customer's team can't review batch requests, because batches have no Transcript, the readable copy of a prompt and response.

Whether or not batches are available, the provider can send each lesson as its own request through the Messages API, which EFS covers in a workspace configured for it.